**Why do my Claude Code Ctrl shortcuts work with a Russian layout in one terminal but die in another?**

The two terminals probably send different information for the keypress. Under a non-Latin layout such as Cyrillic, Claude Code matches a Ctrl shortcut by the key's position on a US layout, but only when the terminal uses the Kitty keyboard protocol and reports that position. In that case, holding Ctrl and pressing the physical W key with Russian active triggers `ctrl+w`.

A terminal that doesn't report the position leaves Claude Code matching whatever it receives. When that is an ASCII control code, the Latin shortcut fires. When the keypress arrives as the Cyrillic character, no binding matches. Keep the Ctrl key names in `~/.claude/keybindings.json` in Latin characters either way.